**Q: My Claude Code PreToolUse hook rewrites a tool's input. What happens now if it adds an extra key or produces something the tool can't accept?**

A: Since Claude Code 2.1.300, the `updatedInput` that a hook returns is validated the same way as Claude's own input. This applies to both PreToolUse and PermissionRequest hooks. Your two cases have different outcomes. Unknown keys are dropped, so an extra key your hook adds does not reach the tool. Input that the tool rejects denies the call, so the tool does not run with it. If calls that pass through your hook started being denied after the upgrade, check whether its `updatedInput` is something the tool accepts.